# How to add your own plugins, skills, and local MCP servers in Claude Desktop on 3P

These steps are for users of Claude Desktop on third-party (3P). They work unless your administrator has restricted what users can add.

## Add a plugin

Open the **Plugins** page and install a plugin or upload one. A plugin is a bundle: it can carry skills, hooks, slash commands, sub-agents, and MCP servers.

## Add a skill

You have three routes: create the skill, upload it, or ask Claude to save one for you.

In Claude Desktop 19.39161.1 or later, creating and uploading happen on the **Plugins** page:

1. Open the **Add** menu.
2. Choose **Create a plugin** or **Upload plugin**.

The **Add** menu in those versions lists no items dedicated to skills, so use the two plugin items even when a skill is all you want to add.

## Add a local MCP server

1. Go to **Settings > Developer**.
2. If your app shows no such page, go to **Settings > Desktop app** instead.
3. There, click **Manage** next to **Extensions**.
4. Scroll down to **Local MCP servers**.

## Know where your additions live

Everything you add this way is saved in your local data directory, and it applies to that device alone. Suppose you upload a plugin on your laptop in the morning and open Claude Desktop on your desktop computer in the afternoon. The upload applies only to the laptop, so you need to add the plugin on the second machine as well.